**Path classification (R1) in rfq-to-quote**

Path classification, labeled R1, is how the rfq-to-quote skill of Claude for Manufacturing decides which geometry path a quote line follows in the design step. Claude is told to read `geometry_path` from the intake form line. If the form has no such field, it classifies from `source_documents` and says so. When the step finds something intake could not see, it reclassifies and records why. For example, an estimator naming a different part's model on file as the starting point turns a C2 (drawing) line into a B line. An earlier revision of the same part never causes that change.